An aquarium-care assistant follows one reef tank for most of a year. It summarized the spring conversation already, and by autumn the history is long again. The developer's first idea is a list of summaries, one per season.

On-demand compaction on the Claude API (beta `compact-2026-09-04`) repeats by replacement instead. A request holding more than one `compaction` block is a 400, so the seasonal list cannot be sent. To compact again, the assistant sends the `compaction` field on a request that starts with the current block:

```python
body = {
    **conversation_settings,  # model, system, tools, thinking, max_tokens
    "messages": [{"role": "assistant", "content": [spring_block]}, *turns_since_spring],
    "compaction": {"type": "summarize"},
}
```

Once the new block comes back, the spring block is retired, and only the newest block is sent from then on.